**Tracking a change in how invoices are collected**

A change of invoice collection method, for instance to `send_invoice` or to `charge_automatically`, leaves a record in Anthropic's Compliance API activity feed. The record reports the newly chosen method in its `new_collection_method` field, although that field is optional and nullable and so is not guaranteed to hold a value. The activity type to request is `invoice_collection_method_updated`:

```
GET /v1/compliance/activities?activity_types[]=invoice_collection_method_updated
```